Three months after her team let an automated trigger start investigations of metric anomalies, a site reliability manager has to report whether it helped. Anthropic's AI-native SDLC playbook names the measures for this setup, which it calls closing the loop: a script detects that a metric has breached its control band, and Claude writes its diagnosis as `intent.md`, the structured document that restarts work at the Plan stage.

The leading indicator is the time from band breach to an `intent.md` in the triage queue, set against the old time from incident to post-mortem action. The detection script's log holds the breach timestamp and tier.

There are two lagging indicators. One is the share of findings that become merged fixes, found by comparing the triage queue with actual PR history. The other is repeat incidents of the same class, which should fall as fixes add cases to the eval suite.